**What does the AppFollow AI Toolkit plugin for Claude do?**

AppFollow AI Toolkit is a plugin in the Claude marketplace that supplies analyst workflows for app research. Its listing names three jobs: finding and tracking apps, understanding what users complain about, and finding keyword opportunities. The workflows run over the AppFollow MCP, which the plugin reaches at mcp.appfollow.io, and they use your own OAuth-authenticated session. In practice you work through slash commands such as /search, /feedback-analysis, /keyword-tracking, /competitors and /aso-audit.